A hackathon team building a trivia-night question writer registered an Amazon S3 bucket with Anthropic, never connected it to a workspace, and now wants the leftover entry gone without losing the bucket. The thing to delete is the External Storage. In Enterprise Frontier Safeguards (EFS, in beta on Claude Platform), that object is Anthropic's record of a customer-owned bucket, not the bucket itself, and its ID starts with `estrg_`. The Admin API call in Python is:

```python
client = anthropic.Anthropic()

deleted = client.beta.organization.external_storage.delete(
    "estrg_01SDCCSbTxrXDpWc1phhtcfK"
)

print(f"id: {deleted.id}")
```

The outcome depends on the bucket's status. With `pending_configuration` or `available`, Anthropic deletes the External Storage at once. An `active` bucket is refused, and a `draining` one takes repeated calls. Anthropic also refuses the delete while the organization's policy lists the bucket.